**Q: Where do we download the government edition of Claude Desktop? The copy on my test laptop only shows the normal claude.ai login, so I think I grabbed the wrong installer.**

No government edition exists, so the installer isn't the problem. Claude for Government uses the same Claude Desktop app that is used everywhere. What connects it to Claude for Government is a set of managed settings that your agency's IT team deploys to each device.

The screen you're seeing matches a device without those settings: until a device has them, Claude Desktop shows the regular claude.ai sign-in. Have IT deploy the managed settings to the test laptop. A user moving from Claude for Government Web then chooses **Sign in with your organization**.